ZDR on Amazon Bedrock, meaning zero data retention, is arranged differently depending on who it's for. A company that wants it for its own use asks its Anthropic account team how to start. A company that wants it for end customers follows a dedicated setup procedure, with the cloud account link started from AWS. Enterprise Frontier Safeguards (EFS) on Amazon Bedrock has a separate procedure of its own, also begun from AWS.